**Hi, I'm new to Claude Code and I'd be much more comfortable reading answers in Japanese. Is there a list of approved languages I have to pick from?**

For responses there's no fixed list. Put the `language` key, a string, in any settings file (user, project, local or managed):

```json
{
  "language": "japanese"
}
```

Claude Code hands the value to Claude word for word as an instruction to always reply in that language, so any language name Claude can read will do, such as `"spanish"` or `"french"`. Check your spelling, though. Claude Code performs no validation, which means a typo raises no error and Claude simply receives the misspelled name as you wrote it.